**Outputs of the EFS Amazon S3 Terraform file**

`BucketName`, `BucketRegion`, `KeyArn` and `TemplateVersion` are four of the eleven outputs of the Enterprise Frontier Safeguards (EFS) Terraform setup file for a customer-held Amazon S3 bucket on Claude Platform. They report the bucket, the region of the bucket and key, the KMS key that encrypts the bucket, and the file's version. The remaining seven give IAM role ARNs: `IngestRoleArn`, `ReadRoleArn`, `MaintenanceRoleArn`, `MediaErasureRoleArn`, `VerifyRoleArn`, `TranscriptsRoleArn` and `ReviewRoleArn`.

```hcl
output "KeyArn" {
  description = "The KMS key that encrypts the bucket."
  value       = aws_kms_key.retention.arn
}
```